**Who executes a shell command that Claude asks for?**

A developer who wants a model such as `claude-opus-5-6` to work with a shell through the Claude API supplies the shell. Claude only picks the command and writes it into a `tool_use` block, the part of a response that requests a tool call. Running the command falls to the developer's own application, inside a bash session that the application owns. The output travels back as a `tool_result` block. Tools with this division of labor are called client tools, and the one for shell commands is the bash tool, version `bash_20250124`.